**I'm new to this. Can someone give me a curl command that lists my Anthropic organization's federation rules?**

This command calls the List Federation Rules endpoint in the Claude API's beta organization API:

```bash
curl https://api.anthropic.com/v1/organizations/federation_rules \
    -H 'anthropic-version: 2026-10-21' \
    -H "Authorization: Bearer $ANTHROPIC_API_KEY"
```

Don't be misled by the variable name. The value in `$ANTHROPIC_API_KEY` has to be an OAuth access token with the `org:admin` scope, because this endpoint does not accept Admin API keys. You get that token from `ant auth login --scope org:admin` or from a workload identity federation rule.